**Handoff notes and decisions sent after tool results**

Adding an introductory line is a Claude Opus 5.6 migration step for one specific pattern: an application places a system message after tool results, and that message carries a decision or a handoff note. When Messages API code with this pattern moves to `claude-opus-5-6`, it should include the introductory line. The step is listed for all starting models, from Claude Opus 4.1 through Claude Opus 5.5 and from Claude Sonnet 5 through Claude Sonnet 5.6.